**When a Workspace Policy blocks changes to an External Key**

As long as an organization's Workspace Policy lists an External Key as an allowed key, the Claude API does not let that key be deleted or reconfigured. The External Keys endpoints under `/v1/organizations/external_keys` report this condition with HTTP status 400. The error code that identifies it is `external_key_in_workspace_policy`.